A freelance engineer named Hana has taken a contract to build an AI agent for a client's online bookshop. She already does her daily coding with Claude Code, and before she commits to any reference project she wants to know whether it connects to that tool or sits apart from it.

Anthropic's commerce agents blueprint includes a Claude Code plugin. The blueprint, which Anthropic announced in its changelog on Sep 2, 2026, is a working reference for building two kinds of agent with Claude: a shopping agent that acts for the customer and a merchant agent that acts for the store. The plugin comes as part of the blueprint, so choosing this reference for the bookshop project also gives Hana a plugin for Claude Code, the tool she works in.